**How Claude deletes TRES rollup rules**

Deleting a rollup rule in TRES Finance follows a set order under the tres-rollup-rules skill of the Claude Code plugin. Claude begins by listing the rules so the user can pick which to remove. It then gets confirmation of the rule IDs, and only after that sends the request. The response has this shape:

```graphql
results { deletedIds failures { ruleId reason } }
```

Claude reports the successful deletions and each failure with its reason, which is usually that the rule has already become active. The call that does the work is the mutation `deleteSubTransactionRollupRules`, whose `ruleIds` argument has type `[Int]!`.